A user of an MCP App may be told that Anthropic hasn't reviewed the connector or the websites it embeds. The notice does not stop the user from allowing those origins. It can appear in the request that Claude makes for a custom connector, meaning a connector added by URL, before embedded sites load. Users of a directory connector whose Verified listing allows the origins get no warning of this kind.